Marco heads a product design studio and needs to see which team members have taken up Claude Design before planning next month's workshops. On a Claude Enterprise plan, List User Activity (`GET /v1/organizations/analytics/users`) returns this per person, given an API key with the `read:analytics` scope.

Each row includes `design_metrics` with four fields. `distinct_projects_created_count` counts Claude Design projects the user created, `distinct_projects_used_count` counts projects the user worked in, `distinct_session_count` counts Claude Design sessions, and `message_count` counts messages sent in those sessions. If Marco requests a range with `starting_date` and `ending_date`, the projects-used and session figures are approximate, with typical error under 2%. Those same two fields are null on aggregated rows where a distinct count cannot be computed.